**Tab management members of `browser_toolset_20260801`, one by one**

`switch_tab` and `close_tab` both require a `tab_id`: the first makes that tab the active one, and the second closes it. `new_tab` and `list_tabs` take no input at all. `new_tab` opens a tab that immediately becomes active, and `list_tabs` reports the inventory of tabs. All four belong to the Claude API's browser use tool, a client toolset whose calls your application executes in a browser it runs. A call that brings a second tab to the front looks like this:

```json
{
  "type": "tool_use",
  "id": "toolu_01N7gVzFEfZjLjgsYwnrPgrF",
  "name": "switch_tab",
  "toolset_name": "browser",
  "input": { "tab_id": "tab-2" }
}
```